Orphaned sessions keep appearing in the logs of an insurance-quote comparison site. Its backend creates a Claude Managed Agents session, then makes a second request to send the shopper's question. When the process dies between the two, the session exists but never does any work.

The July 22, 2026 release made a single call enough. A session can be seeded at creation by passing `initial_events` on this endpoint:

```
POST /v1/sessions
```

The list accepts up to 50 events of two types, `user.message` and `user.define_outcome`. If it is non-empty, the agent loop starts within that same call, and no separate send-events request is needed to begin work.

The site puts the shopper's question into `initial_events` as a `user.message` event and drops the second request, which removes the gap where the process could die.